Answers of the form √n or log n can escape solvers that rely on thinking alone, since the best construction is often an asymmetric one. A brute-force check over n≤10 may expose the pattern those solvers overlooked, and the deep agent is told to treat that pattern as the structure of the proof. This is the argument that Anthropic's math-olympiad skill makes for its mandatory Step 6d, which launches a deep-mode agent with bounded local computation before any abstention is written.